A chief financial officer is curious what her company's shares could be worth if the optimistic forecasts come true, and wants to know how far a model would push each assumption. The dcf-model skill in Anthropic's financial-services GitHub repository covers this with the Bull case, one of the Bear, Base and Bull scenarios in its discounted cash flow (DCF) model.

For the Bull case, revenue growth is optimistic, at the high end of projections, and margins expand significantly. The WACC (weighted average cost of capital) is lower because the risk premium is reduced. Terminal growth is higher, at 3.5-5.0%, compared with the GDP-aligned 2.5-3.0% of the Base case. CapEx (capital expenditure) intensity is reduced. Setting the case selector cell to 3 switches the model to these assumptions.